A paused run is one possible result of sending `user.interrupt` to a Claude Managed Agents (beta) session that has dynamic workflow runs open. The other possibility is that a run keeps running, and the session's events might not reveal which case applies. Pausing might not stop the run's lifetime from passing, so a paused run can end with `timeout_error`. To resume, the client sends a `user.message` asking the agent to continue its runs; after an interrupt, they might be waiting for exactly that message.